**Texas TRAIGA: in force yet? Who enforces, what penalties?**

The AI Governance Currency Watch, a reference file in the AI Governance plugin of Anthropic's anthropics/claude-for-legal repository, lists TRAIGA among enacted US state AI laws and gives its status as of May 2026. It says the law came into force on January 1, 2026. Enforcement belongs exclusively to the Texas Attorney General, penalties run $10K–$200K per violation, and there is a 60-day cure period. Because the file holds that AI law moves faster than model training data, it names the Texas Attorney General's site as the place to verify these details before relying on them.